`max_tokens` covers more than the final answer when extended thinking is in use: the thinking tokens, which Claude spends on reasoning, count toward it as well. A request should leave headroom for them. The extended thinking examples for Claude Sonnet 5.5 in the Claude Cookbook set the value to 16000, as in this Anthropic Python SDK call:

```python
response = client.messages.create(
    model="claude-sonnet-5-5",
    max_tokens=16000,  # thinking tokens count toward max_tokens
    thinking={"type": "adaptive", "display": "summarized"},
    output_config={"effort": "xhigh"},
    messages=messages,
)
```